A first call to the Compliance API can fail because of a skipped setup step: the API has not been enabled for the key's organization or parent organization. The key itself is valid in this case, so the repair is to turn the Compliance API on and resend. The failure is recognizable by status 400, type `invalid_request_error`, and this message:

```text
Compliance API is not enabled for this organization
```